Calendar logic belongs in any verifier of the beta Access Transparency transparency log (Compliance API), because the keys that must sign a just-fetched checkpoint depend on the fetch date. Rotation day is one special case: when a planned rotation reaches its switch date, look at which ECDSA key the checkpoint names, old or new, and require that one. The other special case lasts until February 12, 2027. Up to that date, one key stays off the required list, and that key is the ML-DSA-65 key.